# Change request: stop keeping model reply records

**System:** self-hosted Claude Managed Agents, in which our team runs the server, its database, and the sandboxes.

**Current behavior.** For each model reply, the server saves a record that an administrator can use to find the session and the people behind that reply. Records are kept for 45 days by default, and deleting the session doesn't remove them. They hold no conversation content. They hold IDs and, with single sign-on, people's identifiers, which can be email addresses.

**Proposed change.** Set `store.model_request_retention_days` to `0`. The server then stops writing records and permanently deletes the existing ones from the database, usually within 2 hours of the last restart.

**Steps, in this order:**

1. Upgrade every server to the latest release. An earlier release fails to start with this setting.
2. Set `store.model_request_retention_days` to `0`.
3. Restart the servers.

**What we give up.** Without the records, the server can't find the session behind a reply. Any lookup that an administrator still wants to run has to happen before step 3, because the deletion from the database is permanent.

**What the change doesn't reach.** Database backups keep their copies of the records. Session deletion has a similar limit: deleting a session through the API leaves database backups, exported logs and traces, and anything the agent wrote to a memory store as they were. Approvers should read this request as a change to the live database only.

**Approval needed from:** the administrators who use the reply lookup.